**Q: I run a clinic and I'm wary of software that forces an approval step on me. How much say do I have over review in Claude for Law School Clinics?**

The choice is yours. The cold-start interview, the professor's one-time setup in the Claude for Law School Clinics plugin (Anthropic's claude-for-legal repository), offers three supervision models. With the formal review queue, client- or court-bound output queues, the professor approves it, and all is logged. With configurable flags and informal review, certain triggers label output "CHECK WITH PROFESSOR" and there is no queue mechanism. With lighter-touch, everything carries standard safeguard labels and you supervise through existing structure such as case rounds and one-on-ones. The README leaves this configurable because some clinics want a hard gate while others find it overly prescriptive.